**Is there a way to keep agents and session history on my own infrastructure, instead of hosting just the sandbox?**

There is: self-hosted Claude Managed Agents. It goes further than a self-hosted sandbox. With a self-hosted sandbox, you run only the workspace where the agent's tools execute. With self-hosted Managed Agents, you run the whole Managed Agents service, and agents, sessions, and session history are stored on your infrastructure.

Storage location doesn't end the data flow to Anthropic. By default, every model request still sends Anthropic the conversation history and tool results.

Claude Managed Agents is in beta, and access to the self-hosted service is by request. Contact your Anthropic account team to ask for it.